D&B Finance Analytics lets users take action on a portfolio from Claude, in addition to asking for analysis. Its Claude marketplace listing shows this example: "Create a folder named [Folder Name], move [Company Name] to the folder and assign Alert Profile [Alert Profile Name] to the folder." That single request holds three steps: creating the folder, moving the company and assigning the Alert Profile. The product requires a D&B Finance Analytics license.